**What is "Print on Demand Listings for Etsy" in the Claude marketplace?**

It is a plugin listed in the Claude marketplace on claude.com, and its job is to write listing text for people who sell print on demand products on Etsy. It produces three things for such products: Etsy titles, 13 tags and descriptions. Typical products are T-shirts, mugs and posters. The plugin is tied to the seller's shop on Printify, where Claude reads the product before writing about it. To get it, you use the Add to Claude link on the plugin's marketplace page.